**Why does the RAG notebook read the judge's XML with a regex? Wouldn't a proper XML parser be cleaner?**

A parser that expects a fixed root element is fragile here. In the Claude Cookbook guide "Retrieval augmented generation", the judge is Claude Sonnet 5.5, prompted to grade an answer inside `<evaluation>` tags, and its reply may include the opening `<evaluation>` tag or a short preamble. The Python code therefore pulls out the verdict tag directly:

```python
match = re.search(r"<is_correct>(.*?)</is_correct>", response_text, re.DOTALL)
if match is None:
    raise ValueError("no <is_correct> tag in judge response")
is_correct = match.group(1).strip().lower() == "true"
```

`response_text` is the text of the judge's reply. `re.DOTALL` lets the match span line breaks, and `.strip().lower()` removes surrounding whitespace and ignores capitalization before the comparison with `"true"`.